Splunk, a Cisco Company, offers an integration with the Claude Compliance API, Anthropic's API that lets security and compliance platforms monitor Claude activity. Splunk ingests four kinds of Claude Enterprise data: audit, usage, cost, and spend-limit data. It draws on related Claude APIs as well as the Compliance API. The integration provides CIM-normalized events, ready-made detections, and dashboards for security auditing, governance, and usage and spend analytics. In a Claude Enterprise organization, only the Primary Owner can enable the Compliance API, which must be on before Splunk is connected.